A travel agency's map of staff login locations breaks on some records, because the address reads `0.0.0.0` and the browser reads `UNKNOWN`. The developer assumes the export is corrupt.

These are placeholders from the Compliance API Activity Feed. They appear on account-level activities, the ones tied to a member's account such as `social_login_succeeded`, when the entry was recorded for a member on a domain the parent organization has not verified. In that case `ip_address` is `0.0.0.0` and `user_agent` is `UNKNOWN`. For `claude_user_settings_updated`, every `previous_value` and `current_value` is `null`.

The map should treat these values as unavailable and skip plotting them. Verifying the member's domain brings back most of the details, though not necessarily all. Where the parent organization requires SSO, verification also extends that requirement to the domain.